At a field office, administrator Sofia finds that Chrome shows `ERR_CONNECTION_RESET` for the Claude for Government address, and Firefox on the same computer fails with `PR_CONNECT_RESET_ERROR`. Staff can't finish signing in to Claude Desktop, and she needs to know who to call.

A web filter, firewall, or proxy reset the connection, on either the agency's network or the Claude for Government side. To narrow it down, Sofia opens the address from outside the agency's network, for example on a phone using cellular data.

If the phone shows a web page and not a connection error, she asks the network team to allow the host in that address, plus the other hosts required for network access. If the phone also fails, or the team finds no block, she contacts her Anthropic representative with the address, the time and time zone of the error, and the network's public IP addresses.